# Troubleshooting network and tool settings in Claude Managed Agents

**An environment request with packages returns a 400.** Check `config.networking`. Under `limited` networking, `config.packages` needs `allow_package_managers: true`, and that boolean defaults to false. Once it is set, packages are pre-installed and cached across sessions by `apt`, `cargo`, `gem`, `go`, `npm` and `pip`, in alphabetical order, with pins such as `express@4.18.0` or `pandas==2.2.0` supported.

**The sandbox cannot reach a host.** A `limited` environment allows only what `allowed_hosts` lists. Entries are bare hostnames or `*.wildcard` patterns and must not include a scheme. `allow_mcp_servers` is a separate boolean that is also false unless set. The default mode, `unrestricted`, offers full outbound access apart from a safety blocklist, but `limited` is the recommended least-privilege setting for production.

**The agent still searches or fetches sites outside `allowed_hosts`.** This is expected. `web_search` and `web_fetch` execute on Anthropic's servers, outside the sandbox, so environment networking does not govern them. Use the per-tool `allowed_domains` or `blocked_domains` settings.

**Those domain lists need fixing on a session already under way.** A session's `agent.tools` and `agent.mcp_servers` can be updated in place, permission policies and web domain lists included, and doing so creates no new agent version. The update applies to that session only and is a full replacement, so send everything that should remain. The session must be `idle`; a running one has to be interrupted first.

**A mid-run message has had no visible effect.** A `user.message` sent while the agent works may be picked up at the next turn boundary. To stop the agent and redirect it, send `user.interrupt` followed by `user.message`.